At a travel agency, a data analyst named Farah has lists of numbers generated from destination descriptions for an assistant built on the Claude API. She hopes to label each position in a spreadsheet, one column for "beach content" and another for "cheerful tone", and then filter on them.

Those lists are text embeddings, numerical representations of meaning, and her labeling plan has no firm basis. Each number in an embedding is essentially a score for some quality of the input text, but nobody knows precisely what each number represents. The embedding model learns the meaning of each dimension during training, and that meaning isn't directly interpretable by humans. Labels such as "how happy the text is" or "how much the text talks about oceans" are only conceptual examples. To find relevant descriptions, Farah compares a question's embedding with each description's embedding, which is the core of semantic search.